A spending report on Cowork or Claude Code use cannot be built from session transcripts, because Anthropic's Compliance API puts no token usage or cost in them, whether the session was local (on a user's machine) or remote (in the cloud). Latency is missing too, as are thinking blocks and the raw bytes of files. For the token usage and cost numbers, call the Claude Enterprise Analytics API.